UI verification tools give Claude a way to check interface work by itself. Helpful examples are the computer use tool, the browser use tool and a browser automation MCP server. Their importance rises with the length of an autonomous task, because Claude then needs to verify correctness without continuous human feedback. Providing such tools is one of the recommended practices for tasks that span multiple context windows.